Having just learned that wages may be tight next month, a gym owner asks what to do now. He does not want a long menu of options.

After a run, the cash-flow-snapshot skill in Anthropic's small-business plugin tells Claude to give one line on what happened, then offer the single most relevant next step plus at most two others nearby. If a payroll crunch was flagged, saying "can I make payroll" runs `/plan-payroll`. "Who owes me money?" runs `invoice-chase` to pull collections forward. "Close the month" runs `/close-month`, so the next forecast runs on clean books. The maximum is three offers, and an offer the owner declined is never repeated in that session. If he turns down chasing invoices, it does not come up again in the session.